`tunnel-connect` is the Kubernetes Secret that stores the connect token of a Claude Enterprise MCP tunnel. These bash or zsh commands create a dedicated `mcp-tunnel` namespace, prompt for the token, and save it under the key `connect-token`. Success is reported as `secret/tunnel-connect created`.

```bash
kubectl create namespace mcp-tunnel
(
  printf 'Connect token: '; read -rs TOKEN; echo
  [ -n "$TOKEN" ] && printf %s "$TOKEN" |
    kubectl -n mcp-tunnel create secret generic tunnel-connect \
      --from-file=connect-token=/dev/stdin
)
```